Five skills and a connection to `mcp.makebox.ai` make up one Claude marketplace plugin for Etsy sellers. Two of the skills translate listings: `translate-listing` and `translate-many-listings`. A third, `translate-buyer-messages`, deals with what buyers write. The remaining two are `choose-languages` and `review-translation`. The connector that reaches `mcp.makebox.ai` is named Makebox, and the plugin that includes all of these parts is Translate Listings for Etsy.